Covering for a colleague on leave, Sofia sits at his desk and opens the Claude pane in Outlook with her own Claude account. A choice appears before she can start, and she does not want to destroy his work.

Claude for Outlook offers this choice when a different Claude account opens it and the previous account left conversations or writing style data. Selecting "Delete and continue" deletes the previous account's Claude for Outlook data, which cannot be recovered. Selecting "Use another account" signs out and deletes nothing, so it is the option that preserves her colleague's data.

Sofia's own setup is not fully insulated if she deletes. The Writing style and Instructions fields are shared by all users of the storage, so a deletion can change them for the signed-in user too.